A QA engineer testing an inventory agent sees the helper that predicts demand send back a reply with a broken bracket, and asks whether the main agent should piece the number together anyway. Under the `forecasting` skill in the StockPilot workshop (Code with Claude 2026, W5), it should not. The `forecaster` subagent returns JSON with four fields, `{forecast_qty, confidence, method, flags}`, as in the skill's worked example:

```json
{"forecast_qty": 2100, "confidence": 0.41, "method": "baseline_mean_no_comparable_promo", "flags": ["promo_uplift_uncertain"]}
```

The skill tells the main agent to **parse it strictly**. Malformed JSON counts as an error, "not something to guess around," so the broken reply the engineer found should be treated as a failure rather than repaired by inference.